An organization can deliver Claude Code managed settings in either of two ways: as a single organization-wide settings document, or as group-based profiles. Which of the two is in use is called the serving mode. Moving from one mode to the other shows up in the Claude Compliance API activity feed under the type `org_claude_code_managed_settings_mode_updated`.

```http
GET /v1/compliance/activities?activity_types[]=org_claude_code_managed_settings_mode_updated
```